**Should token counting sway my choice between the two Google Cloud offerings?**

*First project with Claude here. I see "Anthropic managed" and "Google managed" versions on Google Cloud, and I need to know prompt sizes in advance to pick a model per request.*

You can leave it out of the decision, because support is identical. Token counting returns an estimate of a message's input tokens before you send it, and model routing is one of its intended uses. For the Messages API it is available on all models with Claude Models on Google Cloud (Anthropic managed) and equally with Claude Models on Google Cloud (Google managed).

When routing, count with the `model` ID you intend to use, since the count follows that model's tokenizer. Managed Agents doesn't offer token counting.